Schema-combining keywords split into two groups in Claude structured outputs. `anyOf` and `allOf` are supported, apart from certain uses: `anyOf` can't share a schema object with keywords such as `type` or `properties`, and `allOf` can't join conflicting schemas, among other exceptions. `oneOf` and `not` return a 400 error outright. Where you would have written `oneOf`, write `anyOf`:

```json
{ "anyOf": [{ "type": "integer" }, { "type": "boolean" }] }
```

The split holds for JSON outputs and strict tools. Some rules and limits differ on Claude 5.5 and earlier models.